A new analytics team is joining the company, and IT lead Oluwaseun has to extend an existing rule so that it includes the team's workspace. Before changing anything, he wants his Python onboarding tool to show which workspaces the rule is already tied to.

The Anthropic Python SDK keeps a federation rule's workspaces in a nested beta resource, `client.beta.organization.federation.rules.workspaces`, which can both show and extend that set:

```python
workspaces = client.beta.organization.federation.rules.workspaces
current = workspaces.list(federation_rule_id, **params)
added = workspaces.add(federation_rule_id, **params)
```

Both calls go to /v1/organizations/federation_rules/{federation_rule_id}/workspaces and differ by HTTP verb. `list` is a GET that returns `SyncPageCursor[BetaFederationRuleWorkspace]`, and `add` is a POST that returns one `BetaFederationRuleWorkspace`. The method for attaching a workspace is called `add`, not `create`, and in both methods the rule's ID is the first argument.